Before Claude Tag registers a new gateway or authorization server address, the dialog fetches the organization's current connections and makes sure the address doesn't clash with a connected gateway or server. When that list fails to load, registration doesn't go ahead. Recovery runs in order: reopen the dialog, reload the page if the problem remains, and then contact the Anthropic account team. On the **Federated agent access** page, the **Connect a gateway** dialog words this as "Couldn't check the address against your authorization servers", and **Connect an authorization server** as "Couldn't check the addresses against your gateways and servers".